Out of habit, a platform engineer at a weather-data API company reaches for environment variables when tuning the session-review feature of self-hosted Claude Managed Agents. The team runs one Docker Compose deployment and one Kubernetes cluster.

On both of those, risk detection settings go in the server's settings file and not in variables. Read each dot in a key as one level of nesting, so `risk_detection.serve` and `console.timezone` become nested entries. If the file already has a `console` or `risk_detection` section, add the key to that section.

On Kubernetes, the settings sit under `config` in your existing `server` block:

```yaml
server:
  config:
    risk_detection:
      serve: false
    console:
      timezone: UTC
```

Editing the file is only the first step. After changing any of these settings, apply the change.